If two skills for a shared agent carry the same name, the required outcome is that they fail to load; one must not replace the other. A contributor therefore has to pick a name that no existing skill has taken, and also has to identify a named owner for the new skill. These are conditions for review in the skill-shipping checklist of CONTRIBUTING-skills.md, a template in the anthropics/single-agent-loop-kit repository for agents built by many teams.